Action items that Claude adds to long meeting minutes should land directly under the right agenda topic, yet a club-secretary app returns each file as plain, unnumbered text. The app uses the Claude API's text editor tool (`str_replace_based_edit_tool`), and the fix lies in how it answers the `view` command.

Line numbers in a `view` result are not required. They are essential, though, for two parameters to work successfully: `view_range`, which examines a specific section of a file, and `insert_line`, which adds content at a precise location. The format is a number placed before each line, as in `1: def is_prime(n):`. The app's Python handler can add them:

```python
content = "\n".join(
    f"{n}: {line}" for n, line in enumerate(text.splitlines(), start=1)
)
```

Counting starts at 1 because `view_range` line numbers are 1-indexed. The numbered string goes into the `content` of the `tool_result` block.